`egressGateway.ownAPIPortPolicy` addresses a side effect of installing the egress gateway (`cma-egress`) for self-hosted Claude Managed Agents on Kubernetes. The server chart's upgrade adds a network policy that admits every source on port 8400, the API's port. Network policies add up, so your own limit on that port would stop working. Setting the option to `true` in `cma-server-values.yaml` keeps your limit, and your policies must then allow on port 8400:

* Your clients or load balancer
* Sandboxes and the dispatcher in the `cma` namespace
* Pods labeled `anthropic.com/role: environment` in the `cma-server` namespace